Before his startup commits an engineer's time to the Model Context Protocol (MCP) community, a CTO wants the full map of where organized work is happening. So far he has pieced it together from scattered chat messages.

The map he needs is the list of active MCP working groups, the chartered groups that deliver SEPs, extensions, and code. There are fifteen: Apps, Core Primitives, File Uploads, Filesystems, Governance, Infrastructure, Inspector V2, Interceptors, Progressive Disclosure, Registry, SDK, Server Card, Skills Over MCP, Tasks and Events, and Transports. Each has a charter that defines its scope, leads, and operations. With these names in hand, he can match his product's concerns to a group, for example Transports for transport bindings or Registry for the official MCP Registry.